**The five dimensions of the design-critique framework**

The design-critique skill, part of the Design plugin in Anthropic's knowledge-work-plugins repository, organizes a design review into five dimensions in a fixed order: First Impression (2 seconds), Usability, Visual Hierarchy, Consistency and Accessibility. Each dimension carries its own short set of checks.

*First Impression* concerns the first 2 seconds with the design. The reviewer asks what draws the eye first and whether that is the correct element, what the emotional reaction is, and whether the purpose is immediately clear.

*Usability* turns to the user's task. Its four questions are whether the user can accomplish their goal, whether the navigation is intuitive, whether interactive elements are obvious, and whether any steps are unnecessary.

*Visual Hierarchy* examines how the layout ranks its content. It checks for a clear reading order, for emphasis on the right elements, for effective use of whitespace, and for typography that creates the right hierarchy.

*Consistency* has three questions. Does the design follow the design system? Are spacing, colors and typography consistent? Do similar elements behave similarly?

*Accessibility* closes the framework with four items to examine: color contrast ratios, touch target sizes, text readability and alternative text for images.